**Q: Does my admin have to hook up my personal tools before Claude Tag can use them when I DM it?**

You choose those yourself. Each person uses the Your connectors page on their own claude.ai account, at `claude.ai/customize/connectors/yours`, to control which of their personal tools apply with Claude Tag.

Those personal connectors matter in two places: one-to-one DMs with Claude, and your own tasks in a channel. They are separate from the connectors in a bundle, which admins set for whole workspaces and channels. Admins still control some surrounding settings, such as whether DMs are allowed at all, from the Claude Tag admin page at `claude.ai/admin-settings/claude-tag`.